An AI's way of communicating may or may not work for the person collaborating with it. Judging whether that style serves your needs, and more broadly how the AI conducts itself during the collaboration, is a different task from checking its output or its reasoning. In Claude Academy's AI Fluency Framework Foundations course, the AI Fluency framework labels this evaluation Performance Discernment.